**`argument-hint` and later slash command features in Claude Code**

`argument-hint` is a frontmatter entry for custom slash commands, added in Claude Code 1.0.54. It was followed by two more slash command additions. Claude Code 1.0.57 added support for specifying a model in slash commands, and Claude Code 1.0.70 added support for @-mentions in slash command arguments.